**Does Anthropic's agent security guide give an actual rollout process, or only principles?**

It gives a process as well. Anthropic's "Zero Trust for AI agents" guide, dated May 27, 2026, includes an implementation workflow made up of eight phases. The workflow covers identity, access scoping, sandboxing, input and output controls, and memory safeguards. It sits in the guide next to a three-tier Zero Trust framework, with tiers called Foundation, Advanced, and Optimized, that is mapped to organizational maturity and risk tolerance for enterprises deploying autonomous AI agents.